**ZAK token and On Behalf Token in JoinParam**

The ZAK token, short for Zoom Access Key, is passed as `userZAK` in JoinParam in the Zoom Meeting SDK for Windows. The On Behalf Token is meant for specific use cases and is passed as `onBehalfToken` in JoinParam. The zoom-meeting-sdk-windows skill in the partner-built Zoom plugin (anthropics/knowledge-work-plugins) lists both, alongside the App Privilege Token (OBF), as ways to authorize an app joining meetings outside its account beginning March 2, 2026.